A new detector for the anthropics/healthcare fraud-detection skill must fire without an LLM, and its findings must trace back to something public. Anthropic's skill therefore asks two questions of each candidate first. Can it be written as a SQL predicate over corpus and reference tables? Does it name a public rule or table, for example NCCI, CFR, state policy or a fee schedule? PROPOSE-DETECTORS.md labels these gate 1, determinism, and gate 2, citation.